Claude Code is a command line tool from Anthropic that puts Claude models directly in the terminal. A developer uses it to delegate complex coding tasks to Claude while keeping transparency and control over the work. Once the tool is installed, a session begins with a single command typed in the terminal window:

```
claude
```